Two dated values appear in each cURL call that registers, activates or attaches a Google Cloud Storage bucket for Enterprise Frontier Safeguards (beta), and they are easy to mix up. The one with the `efs-` prefix, `efs-2026-10-01`, belongs in `anthropic-beta`. The plain date, `2026-10-21`, is the API version, sent as `anthropic-version: 2026-10-21`. Each Admin API request in the customer-owned storage setup includes both headers when you use cURL.